**Q: I believe the Intuit Accountant Suite connector has tools for bank feed rules and for importing transactions. Have I got that right?**

Yes, the Intuit Accountant Suite connector for Claude lists both kinds. Three tools deal with bank feed rules, and their names cover creating, listing and deleting them. Two more deal with transaction imports, one named for starting and one for checking:

```
bank_feed_create_rule
bank_feed_list_rules
bank_feed_delete_rule

bank_feed_transaction_import_start
bank_feed_transaction_import_check
```

All five carry the `bank_feed_` prefix shared by the connector's other bank feed tools, such as `bank_feed_categorize` and `bank_feed_sync`. The connector is built for accounting and bookkeeping firms that work on QuickBooks client books.